Amara leads a mobile team whose GitHub organization holds dozens of repositories. In the team's Slack channel she wants Claude working on the iOS and Android apps only, and she starts by looking for a list of web hosts to restrict.

With Claude Tag, that list is the wrong control for GitHub. For other services, the allowed websites setting on a credential scopes which systems Claude can call. For GitHub, the repositories granted to the channel do that job instead. Amara gets the result she wants by having only the two app repositories granted to her channel.

One exception applies: git may still be able to clone public repositories that weren't granted. If Claude clones an open-source library that nobody added to the channel, that is consistent with how the grant works.